# Building a log line and dashboard labels for Claude API failures

An operations team wants each failed Claude API call reduced to one searchable line. The error body supplies the fields. At the top level it has `"type": "error"` and a `request_id`, and its nested `error` object has a `type` and a `message`. The outer `type` just says `"error"`, so the inner one is the value worth indexing.

```python
def failure_line(status: int, body: dict) -> str:
    err = body["error"]
    return f'{status} {err["type"]} {body["request_id"]} {err["message"]}'
```

For a request without `max_tokens`, the function yields:

```
400 invalid_request_error req_011CSHoEeqs5C35K2UUqR7Fy max_tokens: Field required
```

Dashboard labels can follow the pairing of status and type:

```python
ERROR_TYPES = {
    400: "invalid_request_error",
    401: "authentication_error",
    402: "billing_error",
    403: "permission_error",
    404: "not_found_error",
    413: "request_too_large",
    429: "rate_limit_error",
    500: "api_error",
    529: "overloaded_error",
}
```

Two of these labels cover more than one situation, and their alert text should say so.

The 429 label, `rate_limit_error`, has two causes. One is sending too many requests, which a retry can get past. The other is a monthly spend cap, and that kind of 429 is not retryable. An alert that reads "throttled, will recover" would be wrong for the second cause.

The 404 label, `not_found_error`, may mean that the endpoint is unknown, that the model was not found, or that the model is unavailable to the calling organization. It is never retryable, so its alert should send someone to check the path, the model ID and the organization's access.